**Two Deno questions from a bird-sighting digest**

A birdwatching club's webmaster is rewriting the weekly sightings digest for Deno. She has two open questions: how to pull in the library that talks to Claude, and how to send its calls through the relay running on her machine.

The Anthropic TypeScript SDK supports Deno v1.28.0 or higher and is imported with the specifier `npm:@anthropic-ai/sdk`. Proxying is a two-step job. First, `Deno.createHttpClient` builds an HTTP client whose `proxy.url` holds the address. Second, that object goes to the SDK under the `client` key of `fetchOptions`, the option that adds runtime-specific settings to requests.

```typescript
import Anthropic from "npm:@anthropic-ai/sdk";

const httpClient = Deno.createHttpClient({ proxy: { url: "http://localhost:8888" } });
const client = new Anthropic({
  fetchOptions: { client: httpClient }
});

const message = await client.messages.create({
  max_tokens: 1024,
  messages: [{ role: "user", content: "Summarize this week's sightings." }],
  model: "claude-opus-5-6"
});
```

The `client` key is the Deno form; Node.js uses `dispatcher` and Bun uses `proxy`.